Claude for Manufacturing, Anthropic's plugin with connectors to Autodesk Fusion, Infor, Microsoft 365 and Oracle NetSuite, can also be used with systems that have no connector. Manufacturers save regular exports from those systems to Microsoft 365. Claude then works from the files to draft a quote or compile a production report.